**Copied `RateLimitException` from a colleague's Java code into my Ruby script and it doesn't exist. Naming convention?**

Ruby's names end in `Error`, not `Exception`. In the Claude API Ruby SDK, the status classes are in the `Anthropic::Errors` module, so the 429 class is `Anthropic::Errors::RateLimitError`.

The full set by HTTP status:

- 400: `BadRequestError`
- 401: `AuthenticationError`
- 403: `PermissionDeniedError`
- 404: `NotFoundError`
- 409: `ConflictError`
- 413: `ContentTooLargeError`
- 422: `UnprocessableEntityError`
- 429: `RateLimitError`
- 504: `GatewayTimeoutError`
- 529: `OverloadedError`

Watch the 401 entry when translating from Java, where that class is `UnauthorizedException`. A class also rescues its subclasses, so list the narrower one first. A status missing from this list, such as 402, is handled by rescuing `APIStatusError` and comparing `status`.